Linking a workspace to your Google Cloud Storage bucket from the command line, and unlinking it later, both go through Claude Platform Admin API workspace requests that set `inference_data_privacy`. The `ant` CLI supplies the credential and `anthropic-version` for these requests but not the beta header of Enterprise Frontier Safeguards, the beta feature that customer-owned storage belongs to. You fill that gap on each attach or detach command by passing `efs-2026-10-01` with the `--beta` flag.